**Reporting a changed file to an MCP client**

A Model Context Protocol (MCP) 2026-07-28 server needs to announce that `file:///project/src/main.rs` was modified. The client opted in through the `resourceSubscriptions` field of its `subscriptions/listen` request, and the subscription ID is `listen-1`. The server puts the file's URI in `params.uri` and the subscription ID in `params._meta`, so the client knows which resource it may want to read again:

```json
{"jsonrpc": "2.0", "method": "notifications/resources/updated", "params": {"_meta": {"io.modelcontextprotocol/subscriptionId": "listen-1"}, "uri": "file:///project/src/main.rs"}}
```

The method used for this JSON-RPC message is `notifications/resources/updated`.